A Zoom App page that might be opened in an ordinary browser needs a fallback path, because the Zoom Apps SDK functions only within the Zoom client. When the page is loaded anywhere else, the initialization step throws an error, so the app should catch it and show a browser preview instead:

```javascript
try { await zoomSdk.config({...}); } catch { showBrowserPreview(); }
```

The method that throws here is `zoomSdk.config()`, and the advice to wrap it every time comes from the zoom-apps-sdk skill in the partner-built Zoom plugin (anthropics/knowledge-work-plugins).